# Worked example: preparing the MongoDB cookbook for Claude Managed Agents

A developer named Priya wants to try `CMA_with_mongodb_atlas.ipynb`, the notebook that connects MongoDB Atlas to an agent on Claude Managed Agents, Anthropic's hosted runtime for stateful, tool-using agents. The notebook is in the `managed_agents` directory of anthropics/claude-cookbooks.

Her Anthropic key is not sufficient for this notebook. It also needs `MONGO_URI`, set to an Atlas SRV connection string. An M0 free cluster works, so Priya uses one.

```bash
export ANTHROPIC_API_KEY="<your key>"
export MONGO_URI="<Atlas SRV connection string>"
```

She has no provider key yet, and that does not block her. A provider key is optional in this cookbook, and all it does is enable the live-embedding and reranker paths. When she later wants those paths, she sets one of two variables:

```bash
export VOYAGE_API_KEY="<provider key>"
# or
export MDB_ATLAS_API_KEY="<provider key>"
```

The notebook covers three connection paths: a host-side custom tool, a self-hosted sandbox and self-hosted MCP. Priya grows curious about the self-hosted sandbox variants and searches the cookbook directory for them. They used to live there, but `managed_agents` holds notebooks, and full apps built on Managed Agents are kept in the `managed-agents` directory of a different repository, anthropics/claude-quickstarts. There she finds the sandbox variants along with the MCP server, the road trip planner, the Sentry triage agent, and the bots for Slack and Linear.